`id` and `tunnel_id` are the two identifier attributes on each item returned by the Anthropic Terraform provider's `anthropic_beta_tunnel_certificates` data source. The `id` attribute is the certificate's unique identifier and is prefixed with `tcrt_`. The `tunnel_id` attribute holds the ID of the tunnel that the certificate is registered against. Both are read-only strings.

```hcl
data "anthropic_beta_tunnel_certificates" "example" {
  tunnel_id = "tnl_..."
}

output "certificate_ids" {
  value = data.anthropic_beta_tunnel_certificates.example.items[*].id
}
```